Explaining the same research to Claude again and again, tracking new papers, and judging whether a new model handles one's work better are three needs of a life scientist. They are met, in that order, by a workspace where Claude knows the research already, a paper-finding agent that reports weekly, and a benchmark of five tasks. Learners build all three during the Claude Academy course AI Fluency for Scientists (beta).